Kwame's podcast-recording service runs on a server with no screen and no loudspeaker. He still needs the session's sound, ideally with each guest's voice available separately for editing.

For headless use, the Zoom Video SDK for Linux provides a virtual speaker, `IZoomVideoSDKVirtualAudioSpeaker`. The Linux API reference in the Zoom plugin, found in Anthropic's `knowledge-work-plugins` repository, defines three callbacks, each receiving `AudioRawData*`, the SDK's raw PCM audio object:

```cpp
class IZoomVideoSDKVirtualAudioSpeaker {
public:
    virtual void onVirtualSpeakerMixedAudioReceived(AudioRawData* data_) = 0;
    virtual void onVirtualSpeakerOneWayAudioReceived(AudioRawData* data_,
                                                    IZoomVideoSDKUser* pUser) = 0;
    virtual void onVirtualSpeakerSharedAudioReceived(AudioRawData* data_) = 0;
};
```

Only `onVirtualSpeakerOneWayAudioReceived` also passes an `IZoomVideoSDKUser*`, so that is the callback where Kwame can tie audio to a particular user. `onVirtualSpeakerMixedAudioReceived` delivers mixed audio and `onVirtualSpeakerSharedAudioReceived` delivers shared audio, each with the audio pointer as the sole argument.